To price material for a make-to-order job without any purchase-order history, there are two permitted substitutes: a current quote from a supplier, or a supplied figure. Either one must carry its date. The fallback replaces the usual basis, which is the amount actually paid on a named purchase order, and it is set out in the quote-build skill of the Claude for Manufacturing plugin in the anthropics/claude-plugins-official repository.